At a shipping company on the Claude Enterprise plan, the Primary Owner is tired of being the only person who curates the add-ons staff use, and she wants her operations lead, Tomás, to take over. Organization plugins are managed in Organization settings > Plugins & skills. On Team and Enterprise plans, Owners and Primary Owners can manage them there. Enterprise plans add another route: a member whose custom role includes managing the organization's libraries can manage plugins too, so giving Tomás such a role meets the need. Before he starts, they check one prerequisite. Plugin marketplaces, the collections through which plugins are distributed to members, can be used only when both Cowork and Skills are enabled for the organization.